**If I let self-hosted Claude Managed Agents sandboxes onto the internet, they still can't touch my Kubernetes API, since that's internal. Correct?**

Don't count on it. A cluster's API endpoint usually has a public address, so sandboxes that can reach the public internet could reach it as well. In self-hosted Claude Managed Agents (access through your Anthropic account team), you block it by listing the address under `egress.clusterCIDRs` in the sandboxes chart's values.

On Google Kubernetes Engine, print the address, using your cluster's name:

```bash
gcloud container clusters describe my-cluster --format 'value(endpoint)'
```

Then put it in `cma-values.yaml`. This excerpt uses an example address:

```yaml
egress:
  mode: publicInternet
  clusterCIDRs:
    - 203.0.113.10/32   # the cluster's API endpoint
```